A ticketing startup sells concert seats through a PHP application and wants Claude to draft replies to refund questions. The infrastructure lead says the team will reach Claude on Amazon Bedrock through `bedrock-mantle`. The developer has an older snippet that calls `Anthropic\Bedrock\Client::fromEnvironment()` and wonders whether to paste it in.

That snippet targets the other Bedrock route. In the Anthropic PHP SDK, `Anthropic\Bedrock\Client` is for `bedrock-runtime` and its `InvokeModel` API. For `bedrock-mantle`, the class is `Anthropic\Bedrock\MantleClient`, and it is built with `new`, passing the AWS region in the named argument `awsRegion`:

```php
use Anthropic\Bedrock\MantleClient;

// $region holds the team's AWS region
$client = new MantleClient(awsRegion: $region);
```

Both classes live in the `Anthropic\Bedrock` namespace, so the developer checks that the import names `MantleClient`.